**Three members written, fourteen to go. What should my Python dispatcher do with the others?**

Context: Claude API, `computer_toolset_20260801`, handling calls myself.

Raise an error for them. Each call's `name` is a member tool, one of the toolset's 17 actions, so match on it and let anything unhandled fall through to an exception:

```python
def handle_computer_action(name, tool_input):
    match name:
        case "screenshot":
            return capture_screenshot()
        case "left_click":
            return click(tool_input.get("coordinate"))
        case "type":
            return type_text(tool_input["text"])
    raise ValueError(f"Unknown or unimplemented member: {name}")
```

Here `capture_screenshot`, `click` and `type_text` are functions you write. The calling code catches the `ValueError` and reports it in a `tool_result` with `is_error: true`. All 17 members are enabled by default, so withhold any your environment doesn't implement by setting `enabled` to `false` under `configs`.